Drafting marketing content across channels means writing for several formats, and Claude's Marketing plugin names six of them: case studies, press releases, landing pages, email newsletters, social media and blog posts. A skill called content-creation drafts all six. It is listed in the plugin next to draft-content, a separate skill that covers the same six formats.